**Controlling which sites an agent searches and fetches**

Two questions shape web access for an agent in the Claude Managed Agents beta. Which sites should search results come from? That list goes on `web_search`. Which sites does the agent actually need to fetch? Only those go on `web_fetch`. Both tools run on Anthropic's servers, so a firewall around a self-hosted sandbox does not limit them. The control is a per-tool allowlist named `allowed_domains`, spelled `AllowedDomains` in C# and Go and `allowedDomains` in Java and PHP.